Tolerances for an imported part have two accepted origins in Claude for Manufacturing, a drawing or the customer's text, and any tolerance found in neither is placed on `unreadables`. None is taken from the STEP file itself. Features also need care, because STEP holds bodies without the history of how they were built; a hole or pocket is inferred from faces and then has to be confirmed at Gate 3. Both rules govern path C1, the unverified STEP import in the `rfq-to-quote` skill.